A user on iOS 18 or above who wants the Claude app one swipe away can place it in the Control Center. That panel opens with a downward swipe from the upper right side of the screen. With it open, the user taps and holds, then taps "Add a Control" and scrolls to the entry to add. The entry for Claude for iOS is "Open Claude", and once it is in place the app can be reached from the Control Center.